**Focus, security, and sharing for Claude Code subagents**

To let teammates use the same specialized workers in Claude Code, commit the project's subagent definitions to version control. For security, and to keep a worker on task, grant it just the tool permissions that are necessary and nothing more. When deciding scope, give each worker a single specific task to excel at. These three habits are recommended best practices for custom subagents, the user-defined assistants that run in their own context window.